An IT director at an insurer is sketching how office staff, developers and automated back-end services could each get access to the same AI model, and she wonders whether one route serves all three. Capitec, the South African bank in Anthropic's customer case study, adopted Claude across the whole business with a route for each group. HR, marketing and the rest of head office use Claude Enterprise. Developers work in Claude Code, the coding agent, and they reach it through Claude Enterprise. Capitec's own servers reach Claude through Amazon Bedrock, and that is where the agents run that pick up when a client calls. The case study gives the aim as letting every part of the bank serve its clients better.